**Q: Is it true that one prompt to the CrowdStrike Falcon Foundry plugin can ask for an integration, a workflow and a UI together?**

Yes, and the example prompt in the plugin's Claude marketplace listing does exactly that:

"Create a Falcon Foundry app with an Okta API integration. Share its listUsers endpoint with Falcon Fusion SOAR. Create a workflow to list users on demand, and a UI extension that displays the results."

The request names an Okta API integration, asks that its `listUsers` endpoint be shared with Falcon Fusion SOAR, adds a workflow that lists users on demand, and finishes with a UI extension to show what the workflow returns.